An image or a document can be part of what a tool gives back to Claude. Results may be delivered as content blocks of three kinds (text, image, and document), or simply as a string, and the SDK's tool signature determines which applies. These return forms, and the multimodal results they allow, belong to tools run by the tool runner, the beta feature in Anthropic's SDKs that automates the tool-use loop.